A `max_tokens: 0` pre-warm call can write to the Claude prompt cache successfully and still leave real user requests missing it. One cause is a settings mismatch: some request values become part of the rendered prompt, so differing values can yield an entry that later traffic does not match. The two settings to keep identical between the pre-warm and the follow-ups are the thinking configuration and `output_config.effort`.